Members may connect a work or school account to Claude without being challenged for a second factor if the organization's policy is aimed at particular applications or contains conditions that let the sign-in skip it. The fix is a separate, condition-free Microsoft Conditional Access policy covering both Claude applications. With a policy that applies, the check takes place at the sign-in used to connect, which is where the Microsoft 365 connector supports multi-factor authentication (MFA).